**How to pick scopes for Zoom Rooms device work**

This guide follows `granular-scopes.md`, the OAuth skill reference in the partner-built Zoom plugin from Anthropic's knowledge-work-plugins GitHub repository. The file maps Zoom API endpoints to granular OAuth scopes. Scopes in its Zoom Rooms, Zoom Rooms Account and Zoom Rooms Calendar tables are written as `zoom_rooms:<action>:<resource>:<level>`, where the action is `read`, `write`, `update` or `delete` and the level is `admin` or `master`.

1. **Match each device profile operation to its scope.** All five are listed at both levels. Listing profiles uses `zoom_rooms:read:list_device_profiles`, and getting one profile uses `zoom_rooms:read:device_profile`. Creating uses `zoom_rooms:write:device_profile`, updating uses `zoom_rooms:update:device_profile`, and deleting uses `zoom_rooms:delete:device_profile`.

2. **Add the device list scope if the app calls List Zoom Room devices.** That endpoint is mapped to `zoom_rooms:read:list_devices:admin` or `zoom_rooms:read:list_devices:master`.

3. **Check Get device information separately.** The plugin's reference gives it only `zoom_rooms:read:device_profile:admin`, which is the same admin scope that Get a device profile uses. No `:master` form appears for it.

4. **Note two more admin-only reads.** Get Zoom Room sensor data is listed with `zoom_rooms:read:sensor_data:admin`, and Get Zoom Rooms virtual controller URL with `zoom_rooms:read:virtual_controller:admin`. Neither has a `:master` variant in the table.

An app that lists devices, gets device information and reads sensor data at the admin level would draw on these listed scopes:

```
zoom_rooms:read:list_devices:admin
zoom_rooms:read:device_profile:admin
zoom_rooms:read:sensor_data:admin
```